**New here. My project targets Python 3.12, but `python3` in the Managed Agents cloud sandbox gives me something older. Do I need to install 3.12?**

You already have it. Cloud sandboxes in Claude Managed Agents (beta), the Anthropic-managed containers behind `cloud` environments, carry four Python versions: 3.10, 3.11, 3.12, and 3.13. The default is 3.11, and that is the interpreter `python3` launches, which explains what you saw.

To use a different version, call it by its own command:

```bash
python3 script.py      # default, Python 3.11
python3.12 script.py   # Python 3.12
```

For managing packages, the sandbox includes pip, uv, and Poetry. Be aware that the common pre-installed libraries, such as pandas, belong to the default `python3` interpreter only.